While merging two internal agents, a backend developer notices that both let Claude search among tools, yet one spells the entry with a date and the other without. He wonders whether one is a typo and which string his logging should match.

Both spellings are valid for the BM25 tool search tool in the Claude Messages API. Its `type` in the `tools` array may be `tool_search_tool_bm25_20251119` or `tool_search_tool_bm25`. Its `name` is always `tool_search_tool_bm25`, with no date:

```json
{
  "type": "tool_search_tool_bm25_20251119",
  "name": "tool_search_tool_bm25"
}
```

The name is how the model calls the tool and how it appears in `tool_use` blocks, so his logging should match on `tool_search_tool_bm25` whichever type an agent declared. The definition also takes four optional fields: `allowed_callers`, `cache_control`, `defer_loading` and `strict`.